Priya, an administrator for a Claude for Government organization, had Claude write up a problem for Anthropic support from inside the admin portal. She closed the tab and waited two days for a reply that never came.

The case was never sent. In Ask Claude, the question panel of the Claude for Government admin portal, **Draft a support case** can appear under an answer. Clicking it has Claude write a case for Anthropic support, but Ask Claude doesn't send the draft anywhere.

To deliver it, Priya follows these steps:

1. Click **Draft a support case** when it appears under the answer.
2. Click **Copy and open Support**.
3. Paste the draft into Anthropic's support chat.

Anthropic's support chat is outside the Claude for Government FedRAMP High boundary, so the pasted text leaves that boundary.